**Is Session Notes the right fit? A short decision guide**

These questions help a Claude Code user judge whether the Session Notes plugin, found on the Claude marketplace, matches what they want from a notepad.

**Are the notes meant for the user or for Claude?**
Session Notes suits notes written for oneself. Its marketplace listing says that the notes are never sent to Claude. A reminder such as a list of things to check later fits that design. An instruction that Claude needs to read does not, because text in the notepad does not go to Claude.

**Should the notes be organized by session?**
The plugin provides one private notepad for each Claude Code session. Someone who thinks of their work session by session gets a notepad that follows the same division, and reaches it with the `/notes` command.

**Where should the text be kept?**
With Session Notes, the answer is the user's own computer. What goes into a session's notepad is saved there as a plain file.

**What comes with the plugin?**
The listing shows exactly one component, a hook named `register.tsx`. "Hook" is the component type that the marketplace assigns to that file in the plugin's list of contents.

A user who wants a per-session notepad, opened through `/notes`, stored locally as a plain file and kept from Claude, is looking for what Session Notes describes itself as offering.